A shipping-container scheduler runs its own identity server, whose HTTPS certificate comes from the company's private certificate authority. The developer needs to tell Anthropic where to find that server's public keys so its tokens can be traded for Claude API access.

When you register an issuer for Workload Identity Federation, the `jwks` field controls how Anthropic obtains the keys that verify JWT signatures. Its `type` selects one of three modes:

- `discovery`, the default, finds the keys through an OIDC discovery document and takes an optional `discovery_base`.
- `explicit_url` fetches the key set from `url`.
- `inline` uses the `keys` that you supply.

Each mode has its own companion fields, which are mutually exclusive, so `url` and `keys` can't be combined. For the private certificate authority, add the optional `ca_cert_pem` string. Both `discovery` and `explicit_url` accept it for issuers that serve TLS from a private CA.